**I'm an admin on a Claude Team plan and I verified our domain. I assumed that lets me move everyone's existing personal accounts into our org. Where's the option?**

There isn't one on a Team plan. Claiming and migrating existing personal accounts on a company domain, called domain claiming, is supported on Claude Enterprise plans only.

As a Team plan admin, you can verify a domain and block new personal accounts from being created. You can't claim or migrate the personal accounts that already exist. The people who own those accounts still have a route in: someone on a Team plan can voluntarily migrate their own personal Claude account into the organization. The move has to come from them, because you can't trigger it as an admin.